# Four mistaken assumptions about how far a Claude Developer API key reaches

A Developer API key authenticates requests to the Claude API. A key scoped to the organization works in several workspaces, and each Claude API request made with it picks one through the `anthropic-workspace-id` header.

**"An organization-scoped key works in any workspace."** It depends on the key's owner. If the owner can't access the workspace in the header, the API can answer with a 404 `not_found_error`.

**"A 404 proves the workspace is gone."** The message ``Workspace `<uuid>` not found.`` covers any workspace outside the key's reach. A nonexistent workspace is one example, and a key that works only in a different workspace is another. The message identifies the workspace by UUID, so it won't match the `wrkspc_` ID in your code.

**"Having a role in the workspace is enough."** The role must allow the specific request. An owner with the Workspace User or Workspace Billing role can't send Messages requests. When the role falls short, the result is a 403 `permission_error` with a message such as `The account linked to this API key does not have permission for this endpoint.`

**"Nothing restricts a leaked key until someone notices."** Two measures can be in place beforehand. Setting an expiration at creation time caps how long the key remains usable after a leak; the expiration can't be changed later. Turning on IP allowlisting, a beta feature, restricts where the leaked key works.